**Getting a 1M-token context window in the TypeScript Agent SDK**

A session gets a million tokens of context through the choice of model. `claude-opus-5-5` is an example of a model that has this window by default, with one caveat: by default its sessions compact near 400K tokens. Alternatively, some models offer a variant marked with a `[1m]` suffix, as in `claude-opus-4-6[1m]`.

```typescript
query({ prompt: "Hello", options: { model: "claude-opus-5-5" } });
query({ prompt: "Hello", options: { model: "claude-opus-4-6[1m]" } });
```

Either identifier is supplied the same way in the TypeScript Agent SDK, as the value of the `model` option.